Claude Code on the web received three additions, among others, in the Claude Code 2.1.323 release. The repository picker for new sessions on a self-hosted environment gained the No repository option. A cloud session's Delete dialog gained a warning for when deleting the session will pause scheduled tasks that run in it. A failure notification was added for a scheduled task's run that can't start because its settings require a sandbox that isn't available where it runs.